Determinism in the setup of a Claude API eval removes run-to-run variance that is unrelated to the system under test. Four sources of such variance are unseeded randomness, unordered iteration that reaches the model or the grader, paths that depend on a timestamp, and stochastic simulators with no fixed seed. The corresponding practice is to pin seeds and to sort anything whose order matters. Sampling parameters are set to the values intended for production.